An old tutorial tells a biology lab's developer to hand a summarizing option to the tool runner so that her Python literature-screening agent survives long runs. Her project uses a current release of the Claude Python SDK, where that advice no longer applies.

The option is `compaction_control`, which enables client-side compaction: the SDK replaces a long history with a summary. The Python SDK removed it in v1.0, so the tool runner in v1.0 and later does not support it.

The replacement is server-side compaction at a token threshold. It works with the Python tool runner: she passes the `compact_20260112` edit in the request's `context_management` parameter, and compaction happens on Anthropic's servers. Anthropic recommends this approach over SDK compaction in any case, citing less integration complexity, better token usage calculation and no client-side limitations.